A text file named "snippets" has grown to hundreds of lines on the desktop of someone building a wedding-planning assistant. It holds `curl` commands for the Claude API, each with a JSON body typed by hand and, for beta features, a header value pasted in. Small edits keep producing missing braces.

Anthropic's command-line tool, `ant`, replaces that file. Every Claude API resource has its own shell subcommand; listing models, for instance, is:

```sh
ant models list
```

Request bodies no longer need hand-written JSON, because `ant` builds them from typed flags or from YAML passed on stdin. Beta resources are reached through subcommands carrying the `beta:` prefix, and that prefix sets the right `anthropic-beta` header automatically, so the pasted header values can go as well.